Sending reminders about approvals is one of the jobs covered by the tool list of the Adobe Workfront plugin for Claude, which has two tools for it. A reminder addressed to participants matches the name `approvals_send_reminder_to_participants`. One addressed to those who are undecided matches the name `approvals_send_reminder_to_undecided`.